**Finance wants to end our Claude Models on Google Cloud (Anthropic managed) subscription on Friday. Anything to finish first for the bucket that holds our Sealed Safety Data?**

Yes, the whole procedure for stopping use of the bucket. Canceling the subscription doesn't take a workspace off its Enterprise Frontier Safeguards (EFS, in beta) customer-owned bucket, and deleting the project doesn't either.

Before either action, respond to open Safety Cases and wait until they close, take every workspace off the bucket, and confirm with test requests that no new objects arrive. Then stop pipelines that apply the Terraform setup file, get your Anthropic account team's confirmation, and remove Anthropic's grants. Doing these out of order can lose data, and some steps involve waiting, so Friday may have to move.